**Q: Once Anthropic approves an EFS application, is accepting the terms the only way to wrap things up?**

There are two endings after approval of an Enterprise Frontier Safeguards (EFS, in beta) application. You can accept the EFS terms, or you can finish without them and get only the data retention exemption. That exemption lets eligible internal use organizations that already have Legacy zero data retention (Legacy ZDR) use supported Covered Models, the models that require data retention, under Legacy ZDR.

On Claude Platform, decide between the two before you open setup. Follow the Verification Portal's prompts, stop when they reach the terms, and then take the route that you chose. You can't undo accepting the terms yourself, while a company that finishes without them can accept them later.